Seeing Sentry in Claude's list of accessible services is the sign that the connection to Claude Tag is live. To get that list, choose a channel where the Sentry connector is on, begin a fresh thread rather than an existing one, and ask Claude this question:

```text
@Claude what can you access from this channel?
```

This is the verification step to run after saving the Sentry connector.